`~/.config/zoomus.conf` is the config file that a Zoom Meeting SDK for Linux bot needs for audio in Docker. The Zoom plugin's `meeting-sdk/linux` skill attributes the issue "No audio in Docker" to a missing PulseAudio config and gives creating this file as the solution. The skill's commands for writing it are shown here.

```bash
mkdir -p ~/.config
cat > ~/.config/zoomus.conf << EOF
[General]
system.audio.type=default
EOF
```